**Runbook entry: what the on-call engineer checks about Claude API limits**

Keep this entry at hand during any shift that covers a service calling the Claude API at `https://api.anthropic.com`. It lists where the organization's limits are displayed and what to do when they are too small.

**Step 1: read the per-minute allowance.** Sign in to the Claude Console and open `https://platform.claude.com/spending/rate-limits`, the Rate limits page. Two abbreviations matter there. RPM means requests per minute, and TPM means tokens per minute. The organization's usage tier, the level under which its limits are organized, fixes a maximum for each of the two, so compare both with the service's own traffic figures.

**Step 2: read the monthly allowance.** A different Console page, Spend limits, shows the highest cost that the organization's API usage may reach in a month. Its address is `https://platform.claude.com/spending/spend-limits`. The two addresses differ only in the last path segment, so confirm which page is open before copying a number into the shift log.

**Step 3: name the mechanism correctly.** When the log describes how the Claude API applies rate limits, call it the token bucket algorithm, which is the algorithm that the API uses for rate limiting. Anthropic's Rate limits page at `https://platform.claude.com/docs/en/api/rate-limits` covers it in detail.

**Step 4: record the result.** Write down three values: the RPM maximum, the TPM maximum and the monthly spend limit, each with the date on which it was read. The date is useful because an organization can move to a higher tier over time.